`supplier-quote-request`, a skill in the Claude for Manufacturing plugin, tracks supplier responses to an RFQ against a due date. When a supplier misses that date, the skill records the status `no response` along with the number of days past due, and it produces a chase draft, a follow-up email for the buyer to send. The sourcing event stays open. In the bid comparison, that supplier's bid is stated to be missing.